Some Zoom integrations have to create a meeting, handle webhook updates and keep their OAuth tokens refreshed safely, all within one design. The partner-built Zoom plugin for Claude, published in the anthropics/knowledge-work-plugins repository on GitHub, addresses that combination with a single solution that handles the three tasks simultaneously. That solution is laid out in the plugin's reference guide titled "Meeting + Webhooks + OAuth Refresh Orchestration".